A game publisher's security developer drafts an upload filter for Claude with two branches, labeled and unlabeled. That design leaves real cases undecided. In Inference hooks, the Claude Enterprise feature that asks your AI security server for an allow or deny verdict, the beta file checks report Microsoft Purview sensitivity labels through `file.sensitivity_labels.type` in each file frame (the message for one upload). The field gives one of four answers:

- `found`: `labels` lists what Anthropic found.
- `unreadable`: the file can hold a label, but none could be read.
- `not_applicable`: Anthropic doesn't read labels from this kind of file.
- `not_checked`: the read didn't happen or didn't finish.

The verdict for each answer is the publisher's own policy, but the rule must state an outcome for `not_checked` and for `unreadable`. Any value the code doesn't recognize should take the same path as `not_checked`.